A contracts manager new to software deals assumes that whatever a subscription agreement says about renewal notice is final, wherever the parties are located. A colleague tells him it depends on the place.

The saas-msa-review skill in Anthropic's claude-for-legal repository, part of the commercial-legal plugin, agrees with the colleague. It describes four kinds of SaaS (software as a service) terms as jurisdiction-sensitive: auto-renewal notice requirements, price-escalation caps, data-portability mandates and subprocessor rules. According to the skill, California, New York and EU rules diverge materially, and some states have auto-renewal statutes that override private contract terms. In such a state, the contract's wording on renewal may not be what governs. The skill's review applies the team's playbook positions, which assume the governing law recorded in the team's commercial-legal CLAUDE.md.